**The `source` attribute of the `<channel>` tag in Claude Code**

`source` is an attribute on the `<channel>` tag, the wrapper around each event that a channel server pushes into Claude's context in Claude Code. Channels are MCP servers and are in research preview. Claude Code fills in `source` automatically, using the server's configured name. For a server named `your-channel` that sends the meta entries `severity: 'high'` and `run_id: '1234'`, the event arrives in this form:

```text
<channel source="your-channel" severity="high" run_id="1234">
build failed on main: https://ci.example.com/run/1234
</channel>
```